Call count is often the dominant latency term for a multi-turn agent built on the Claude API. Every model call in the loop pays its own time to first token (TTFT), the wait between sending a request and receiving the first output token, so that wait is repeated once per call. Agent-loop latency levers attack this in two ways: they reduce how many calls a task needs, or they let calls overlap in time.